After switching a car-rental counter assistant to Claude Fable 5.2, the team sees 400 errors on every request that insists on a function call. Claude Fable 5.2 and 5.1, Claude Mythos 5.2 and 5.1, Claude Opus 5.6 and 5.5, and Claude Sonnet 5.6 and 5.5 reject the `tool_choice` types `any` and `tool`, whatever the thinking settings.

The fix in the Claude Messages API starts with leaving `tool_choice` at `auto`. Every model accepts it, and Claude can think or explain before calling. Then the team asks what the forcing was for:

* To get one specific tool called, ask for it in a `user` message. Claude might still skip the call, so check for a `tool_use` block.
* To get inputs matching the tool's schema, use strict tool use (`strict: true` on the tool definition).
* To get a response in a fixed JSON shape, use structured outputs.